The Compliance API shows pre-upgrade sessions under the new project for as long as that project exists. This concerns Claude Enterprise organizations whose classic claude.ai project was upgraded to the new projects experience. Until Delete project is run, sessions from before the upgrade are listed as part of the new project. Those same sessions can nonetheless remain once the delete has finished.